Kwame's script for a community radio station handles blocked note saves by looking up the note that is in the way. Today it broke: the error said the location was blocked, but the identifier it was supposed to look up came back blank.

A blank value is a defined outcome. In the beta Memories API for Claude Managed Agents, a `memory_path_conflict_error` (HTTP status 409) has an optional string field, `conflicting_memory_id`. It holds the ID of the memory that blocked the write, in the form `mem_...`, or an empty string if that memory can't be identified. When it is empty, the request should be retried.

Kwame adds a branch to his handler. With a `mem_...` ID, the script goes on to rename, delete or update that memory. With an empty string, it sends the original request again.